**The life of a file ID in the Claude Files API (TypeScript SDK)**

A file enters the Claude Files API through `client.files.upload()`, and the object that comes back carries an `id`. This string, which looks like `file_011CNha8iCJcU1wXNR6q4V8w`, is the handle for later management of the file. Per-file methods such as `client.files.retrieveMetadata` and `client.files.delete` take it as their string argument.

```typescript
import Anthropic, { toFile } from "@anthropic-ai/sdk";
import fs from "fs";

const client = new Anthropic();

const uploaded = await client.files.upload({
  file: await toFile(fs.createReadStream("report.pdf"), undefined, {
    type: "application/pdf",
  }),
});

const meta = await client.files.retrieveMetadata(uploaded.id);
console.log(meta.filename, meta.size_bytes);

await client.files.delete(uploaded.id);
```

In the middle of the file's life, `retrieveMetadata` is the TypeScript method that describes it. The `console.log` line prints the file's name and its size in bytes.

The last statement ends the file's life with one call, and deleting costs nothing. Without that call the file persists, unless it was uploaded with an optional expiry. An expiry is set at upload through `expires_in_seconds` and can't be changed later. It isn't a guaranteed-deletion control, and a message that references an expired file fails.

All three calls go through `client.files` and send no beta header. The Files API is out of beta, so with `@anthropic-ai/sdk` 0.119.0 or later the older `files-api-2025-04-14` header isn't used. Amazon Bedrock and Google Vertex AI don't offer the Files API.